# How to add the Microsoft 365 connector on Claude Team and Enterprise plans

**Who can do this.** You need to be an Owner or Primary Owner of the Claude organization. On Enterprise plans only, a member can also add the connector and limit its tools if their custom role sets **Libraries** to **Can manage**. A separate role, the Microsoft Entra Global Administrator, approves the connector afterward. One person can hold both roles.

**When.** Add the connector before anyone tries to connect.

**Steps**

1. Open **Organization settings > Connectors** at claude.ai/admin-settings/connectors.
2. If **Add** appears, select it and then **All available**. If it doesn't, open the directory from that page.
3. Find **Microsoft 365**.
4. Pick an option such as **Connect for your team** or **Make available to org members**. It may be listed under **Admin**.
5. Read the **Microsoft Entra Admin setup required** notice, select **I understand**, and continue.

**Microsoft 365** now appears in your list on the **Connectors** page, but members still have to wait for approval on the Microsoft side before they can connect.

**Getting the approval.** A Global Administrator approves the connector one time for the tenant, meaning your organization in Microsoft Entra. An administrator with a Claude account can approve from Claude, and one without can approve in Microsoft Entra. An administrator who received a link that an Owner sent from Claude opens it, signs in, reviews the permissions, and accepts.

**Right after approval.** The approved permissions can include ones that change content, so decide what Claude is allowed to do as soon as the approval goes through.